An estimator covering for a colleague on leave opens a half-finished quote and asks Claude, "Where do you need my sign-off?" A reply that every approval is still pending would leave him no wiser.

The `rfq-to-quote` skill in the Claude for Manufacturing plugin tells Claude to answer with the full gate table: each gate, its step and what the estimator does there. That covers Gate 1 at step 4 (send the questions), Gate 2 at step 5 (confirm bid/no-bid), Gate 3 at step 8 (confirm the design) and Gate 4 at step 11 (release the quote). The skill notes that "All four gates are still with the estimator" is true and tells them nothing. Whenever the chain stops, it names the gate and step. What a yes does and does not cover is defined in `../../shared/approval-gates.md`.